Where should a Claude API cost reduction effort begin? The starting move is the one that bills repeated input at a small fraction of the base input price while leaving output quality unchanged. It is applied before input trimming, batching, effort changes or a model switch, and it is left running for good instead of being treated as a temporary measure. That first and permanent lever is prompt caching.